An adoption lead at a publishing house, Fatima, wants a weekly count of the times editors said no to Claude in Word. Counting failed calls gives a number that looks too low.

Her figures come from `agent.tool_execution` spans in the Claude for M365 custom OpenTelemetry collector, available on Claude Enterprise and direct-provider deployments. A refusal during a run is recorded in two ways.

For a `deferred` tool, one that the add-in does not hold for approval before it starts (such as `execute_office_js`), declining the approval card usually ends the span with `tool.success` `false` and `tool.error_type` `user_rejected`.

Some `auto_accept` tools also ask during the run. Examples are `update_instructions`, which changes the user's saved instructions, and `update_setting`, which changes a setting such as web search. When the user declines one of those changes, the span still shows `tool.success` `true`. Fatima has to read `tool.output`, which holds the outcome.